Which authority hears about a breach of trial confidentiality depends on the regime: under HIPAA the report goes to OCR, the Office for Civil Rights, and under GDPR it goes to the supervisory authority. The sponsor and the institutional review board are informed as well, along with participants if they are identifiable, and measures to mitigate the breach are put in place. This breach procedure closes subsection 10.3, Confidentiality and Privacy, in the clinical-trial-protocol skill of Anthropic's anthropics/healthcare GitHub repository.